**Before and after: a Python client when the Foundry resource changes along with the hosting option**

Claude in Microsoft Foundry offers two hosting options, Hosted on Azure and Hosted on Anthropic. A team runs Claude Opus 5.5, which is available in both, and moves it from Hosted on Anthropic to Hosted on Azure, the option recommended for most workloads. The procedure is to create a new deployment of the other hosting version, pass its name in `model`, and delete the old deployment after traffic has moved.

Before the move, the deployment used its default name, which matches the model ID:

```python
from anthropic import AnthropicFoundry
from azure.identity import DefaultAzureCredential, get_bearer_token_provider

token_provider = get_bearer_token_provider(
    DefaultAzureCredential(), "https://ai.azure.com/.default"
)
client = AnthropicFoundry(
    resource="team-resource-old", azure_ad_token_provider=token_provider
)
deployment = "claude-opus-5-5"
```

The team placed the new deployment in a new resource and gave it a custom name:

```python
client = AnthropicFoundry(
    resource="team-resource-new", azure_ad_token_provider=token_provider
)
deployment = "support-opus-azure"

message = client.messages.create(
    model=deployment,
    max_tokens=1024,
    messages=[{"role": "user", "content": "Hello!"}],
)
```

Two values changed for two reasons. The `model` value changed because requests identify a deployment by its name, which is the model ID only by default. In C# and Go the field is `Model`. The `resource` value changed because a new Foundry resource requires the application's endpoint and credentials to point to it. Had the team reused the existing resource, the endpoint URL and authentication would have stayed the same.

Should the updated client report `Invalid model parameter`, set `model` to the deployment name, then check in the Foundry portal that the deployment exists and is correctly configured.